A Zoom Team Chat bot built on the Chatbot API has two more credentials on its list than an integration that posts as a user through the Team Chat API. The Zoom plugin's Team Chat get-started guide, in Anthropic's knowledge-work-plugins repository, has developers collect them from the app config. The general pair is `ZOOM_CLIENT_ID` and `ZOOM_CLIENT_SECRET`. The additions are `ZOOM_BOT_JID`, for the bot type, and `ZOOM_ACCOUNT_ID`, for bot-type use cases.